Capacity planning becomes its own task for some organizations moving from Claude Haiku 4.5 to Claude Haiku 5.5. The ones affected are those with a commitment tied to the older model, because Claude Haiku 5.5 does not support that arrangement. Editing request code does not settle the question; capacity for the new model is planned separately. The unsupported feature is Priority Tier.